# Troubleshooting: an MCP App works in one host and fails in another

**Symptom.** An app built on MCP Apps, the official Model Context Protocol (MCP) extension for interactive user interfaces, runs in one host but misbehaves in a second one, or stops working after an update to the `@modelcontextprotocol/ext-apps` SDK.

**Start from the stable specification.** The initial stable MCP Apps extension specification was published on 2026-01-26, and the foundational proposal, SEP-1865, was marked Final on 2026-01-28. Compare the behavior of the app and of each host with what the specification requires.

**If the failure followed an update,** look for a documented breaking change. The MCP Apps Working Group's success criteria call for breaking changes to be rare, documented, and preceded by an appropriate deprecation and migration path. Versioning, capability negotiation, protocol alignment and SDK maintenance all belong to the specification and SDK evolution workstream. The group's charter (initial version 2026-05-21) lists it as In Progress, with @idosal, @liady and @ochafik as champions.

**If two hosts disagree,** the topic is conformance and cross-host interoperability. The same charter marks that workstream In Progress, with @idosal as champion, and gives it three parts: an official validator, public platform tests, and compatibility reporting.

**If the fault seems to lie in the specification or SDK,** it is within the group's remit. Its criteria include active maintenance of the specification, SDK, reference host and examples, with responsive triage of specification and SDK issues. A bug in your own app is different, since individual apps remain the responsibility of their authors.